A guitar repairer named Tomasz posts workshop videos on YouTube and is curious about two things: who is actually watching, and how they found him. He suspects that many viewers arrive by typing a problem into the YouTube search box, but he doesn't know which words they use.

Both questions fall within the Windsor.ai for YouTube & Video plugin, which Windsor.ai makes and which brings read-only YouTube channel analytics into Claude. On the first question, it breaks a channel's audience down by age, gender, country, device and subscribed status. On the second, it shows traffic sources, meaning the routes by which viewers reach the videos, along with the YouTube search terms behind them. Tomasz can therefore see the countries and devices his viewers come from, whether they subscribe, and the search terms that led them to his repair videos.